Change plans, analytics guardrails and mobile merchandising for Wix Stores are the listed uses of a skill that builds conversion experiments whose outcome can be measured. Each experiment centers on an observed signup, offer, gallery or product page. The skill comes with the Claude marketplace plugin WiX Stores Sales & CRO - Automations.app, where it is named `wix-stores-cro-experiments`.